**400 from the MCP tunnel setup component**

Status 400 in the setup log of a Claude Enterprise MCP tunnel has four documented causes. With `maximum of 2 non-archived certificates`, make room for the new CA (certificate authority). For an archived tunnel, set up a new tunnel, because archiving is permanent. For a customer-managed encryption key that is disabled or revoked, have the key turned on again. For your organization's configuration, contact your Anthropic account team.